**Where a Claude Tag thread starts**

The starting place of a Claude Tag thread in Slack determines three things: what Claude can reach, who else can pick the work up and which standing conventions apply. In a channel, for instance, Claude uses the channel's connections, which an admin sets, along with the channel's memory. In a one-to-one DM, Claude uses your own claude.ai connectors, works outside channel and workspace memory, and only you see the work.